**Where do error reports from self-hosted sessions go, and how do I stop them?**

Anthropic error-report uploads go to `browser-intake-us5-datadoghq.com` on port 443. In a Claude Code self-hosted environment, where cloud sessions run on runners you deploy in your network (public beta on Team and Enterprise plans), they're sent only when error reporting is enabled for the session's account. Either of these variables suppresses them, and you need only one:

```bash
DISABLE_ERROR_REPORTING=1
```

```bash
DISABLE_TELEMETRY=1
```

With uploads suppressed, or with error reporting not enabled for the account, your egress rules don't need that host.